**Q: Reinstalling a Claude Enterprise MCP tunnel after removing the old install. `kubectl create namespace mcp-tunnel` returned `AlreadyExists`. Safe to ignore?**

Only after a check. List the namespace's Secrets:

```bash
kubectl -n mcp-tunnel get secrets
```

The error is harmless if no Secret of the removed install remains from before you began storing the new connect token. Leftovers matter because the tunnel's setup component keeps any certificate authority (CA) that it finds in the namespace.

If an old Secret appears, choose another install name containing `mcp-tunnel`. Then create the namespace and the `tunnel-connect` Secret, which holds the connect token, again under that name. Should your first attempt have created `tunnel-connect` in the old namespace, delete that Secret.